**Troubleshooting: the Claude Tag footer shows a model you didn't expect**

In Claude Tag (Claude in Slack, on Team and Enterprise plans), one Claude model writes each reply, and the reply's footer names it. You choose the model with a plain-language request to Claude. When the footer doesn't match what you expected, check these causes.

**Symptom: you asked for a switch, and the acknowledgment still names the old model.**
This is normal. Claude writes the acknowledgment before the switch takes effect, so its footer carries the previous model. Look for the new model in the footer of the reply after it. If the session can't switch to the model you named, Claude says so in that same reply.

**Symptom: a thread changed models although nobody in it asked.**
The channel's default model, which is the model that new threads start on, may have changed. A thread already underway picks up the channel's new default at the next message that anyone posts there. Threads in which someone had already asked Claude to switch models are exempt.

**Symptom: you turned off fast mode, and the footer still names an Opus model.**
Fast mode gives faster output at a higher cost per token and runs on Opus models, so Claude may have moved the thread from another model, such as Sonnet, to Opus when fast mode was turned on. Sending the command below restores standard speed but leaves the thread on Opus.

```text
@Claude !fast off
```

To get the earlier model back, ask Claude in the thread to switch to it.